**`\@` in YAML and JSON passed to `ant`**

The escape `\@` tells the `ant` CLI that a leading `@` is ordinary text and not a file reference (a path whose contents get inlined). It applies in stdin documents and structured flag values such as `--message`. Unquoted or single-quoted YAML takes `\@username`; double-quoted YAML or JSON takes `"\\@username"`.

```bash
ant messages create \
  --model claude-opus-5-6 \
  --max-tokens 1024 \
  --message '{role: user, content: [{type: text, text: "\\@username"}]}'
```

The shell's outer single quotes don't determine the form; the double quotes inside the value do.